A loop that treats every listed item as a text document can go wrong when browsing a Claude Managed Agents (beta) memory store. Some items may be `MemoryPrefix` entries and others `Memory` entries, and the caller needs a branch for each. The listing can be cut down by path prefix with `path_prefix` and by depth with `depth`. The operation that behaves this way is ListMemories, reached at `GET /v1/memory_stores/{memory_store_id}/memories`.